**Where the answers to a bulk job are**

Elena, a graduate researcher, submitted a large group of abstracts for Claude to summarize. She has the job's ID and has started writing her own HTTP download and line-by-line parser to get the summaries.

Her job is a message batch, and the Anthropic Python SDK has a method for its output in the beta namespace: `client.beta.messages.batches.results(message_batch_id)`.

```python
# client is the Anthropic Python SDK client
results = client.beta.messages.batches.results(message_batch_id)
```

The call fetches GET /v1/messages/batches/{message_batch_id}/results. It returns `JSONLDecoder[BetaMessageBatchIndividualResponse]`: a decoder for JSONL (JSON Lines, one JSON value per line) whose items are typed as `BetaMessageBatchIndividualResponse`. This differs from `client.beta.messages.batches.retrieve(message_batch_id)`, which returns the `BetaMessageBatch` object itself. Both methods take the batch ID as their only argument, and Elena uses `results` for the individual responses.